When a material fact is misstated without reasonable grounds for believing it true, with intent to induce reliance or in the course of business for others' guidance, and the plaintiff justifiably relies and suffers proximately caused damages, the five elements of one baseline template are present. Purely economic loss may be unrecoverable under the economic loss rule, and a fiduciary or special relationship is required in some jurisdictions but not others. The claim-chart skill in Anthropic's litigation-legal plugin (repository anthropics/claude-for-legal) files this list, a starting point rather than controlling law, under negligent misrepresentation and cites Restatement (Second) of Torts § 552.